Analysis scripts, data pipelines and computational problems are the kinds of research coding work Anthropic says Claude can work through while explaining its reasoning. The writing and debugging happen directly in the user's terminal or IDE, meaning integrated development environment. For coursework across disciplines, Anthropic frames this as giving students a collaborator that helps build understanding. The product its higher education page lists for this is Claude Code.